**There's no `data/tunnel-token` file on my host, but a coworker's script reads one. Did my MCP tunnel install break?**

Probably you installed manually and your coworker used programmatic access. For MCP tunnels on Claude Platform (research preview, Docker Compose), the origin of these values follows the install path. With programmatic access, they are read from files:

```bash
export TUNNEL_DOMAIN=$(sudo cat data/tunnel-domain)
export TUNNEL_TOKEN=$(sudo cat data/tunnel-token)
```

In the manual flow, you copy both from the tunnel detail page in the Claude Console. The **Domain** has the form `abcd1234.tunnel.anthropic.com`. Clicking the eye icon next to **Token** fetches the token, and the copy icon copies it:

```bash
export TUNNEL_DOMAIN=YOUR_TUNNEL_DOMAIN_HERE
export TUNNEL_TOKEN='eyJ...'
```